**My understanding is that Inscribe's AI Fraud Analyst does more than inspect documents, and that it also checks applicants and writes up a report. Correct?**

That matches how Conor Burke, Inscribe's CTO and co-founder, described it in Anthropic's case study: "Our AI Fraud Analyst can detect fraud in images and PDFs, verify applicant details through KYC and KYB checks, uncover risky transactions, and provide auditable risk reports – all in about 90 seconds." KYC stands for know your customer and KYB for know your business. The AI Fraud Analyst, recently launched at the time of the case study, is one of Inscribe's AI Risk Agents, the Claude-powered tools it provides to banks and fintechs.